To tell whether a TikTok ad is wearing out, one method sets the ad's first half against its second half. The measures compared include cost per thousand impressions (CPM), the click-through rate labelled CTR (destination), frequency and cost per result. Hook rate, based on 2-second and 6-second views, is added when the data comes from exports. This method is what the Claude marketplace plugin TikTok Ads Skills by PaidSync.ai lists for its tiktok-creative-fatigue skill.